Only one kind of hook fires after a `claude -p` run (Claude Code's non-interactive mode) receives SIGTERM. Before it does, any Bash command still in progress has its process tree terminated, and the session shows that command as killed. From the signal until exit, no further tool call begins and no further request goes to the model. The hooks that do run just before Claude Code exits are the `SessionEnd` hooks.